**The `office_agents` values of `product_surface`**

`office_agents` begins a family of values for `product_surface`, the field naming the product of a Claude Compliance API local session. Claude for Microsoft 365 is reported by app as `office_agents/excel`, `office_agents/powerpoint`, `office_agents/word` or `office_agents/outlook`. The Claude add-ins for Google Docs, Google Sheets and Google Slides are reported as `office_agents/google_docs`, `office_agents/google_sheets` or `office_agents/google_slides`. With no suffix, `office_agents` means Claude for Microsoft 365 or one of the Google add-ins, with the app not identified.